**Which addresses can an MCP tunnel proxy dial?**

Only RFC1918 private ranges are permitted by default, so an upstream at `10.0.0.5` qualifies and one on a public address does not. That is the starting behavior of the proxy in MCP tunnels on Claude Platform (research preview). To permit a different set, give IPv4 CIDR ranges or single addresses in `upstream.allowed_ips`. To remove the check altogether, set `upstream.disable_ip_validation` to `true`. A configuration may use one of these two fields, never both.